**Briefing: deadlines measured in years in the legal-clinic plugin's plausibility bands**

Anthropic's legal-clinic plugin, Claude for Law School Clinics, includes a file of plausibility bands for California and federal deadlines. These are rough ranges for spotting large errors in dates that students calculate themselves, and the citations need verification unless a supervisor has replaced them.

*California statutes of limitations.* Four claim types appear, each cited to the Code of Civil Procedure (CCP). Personal injury runs about 2 years from injury (§ 335.1), with discovery rule complications noted. A written contract claim runs about 4 years from breach (§ 337) and an oral contract claim about 2 years from breach (§ 339). Fraud runs about 3 years from discovery (§ 338(d)).

*One-year periods.* Three rows share a band of about 1 year but start from different events, and each carries its own warning:

- A California Fair Employment and Housing Act (FEHA) right-to-sue lawsuit counts from the right-to-sue notice issued by the CRD, California's Civil Rights Department (Gov. Code § 12965). Older accrual rules may apply pre-amendment.
- The asylum one-year filing rule counts from the most recent entry (8 USC § 1158(a)(2)(B)). Exceptions exist.
- A § 2254 habeas petition counts from final state judgment or from new fact or law (28 USC § 2244(d)). Tolling rules apply.

*Shorter immigration periods.* Other immigration rows are not measured in years. A motion for reconsideration before EOIR, the Executive Office for Immigration Review, sits at about 30 days after the final order (8 CFR § 1003.23(b)(1), to be confirmed). A typical EOIR or immigration court response or motion has no universal default; it follows the notice to appear (NTA) or the order, which must be read and not assumed.